Removing `thinking` and `redacted_thinking` blocks is one Claude API remedy for kept turns whose reasoning would fail the prefix check, as happens after a cut or a summary that your code wrote. Both block types have to go, while every other block in those turns stays where it is. A model with preserved thinking, such as Claude Fable 5.1, then reads the turns without that reasoning, and output tokens can increase. The alternative is the beta setting `prefix_mismatch_behavior: "drop_block"`, which carries the same cost.